An operations assistant at a small architecture studio likes to know exactly what a connector can do before she adds it. She asks which actions Claude would have available if she linked it to her task workspace.

The Taskaid connector for Claude, for a personal workspace of task management and day planning, provides eight tools:

```
save_comment
save_list
save_plan
save_task
search_tasks
view_lists
view_plan
view_task
```

Four of them begin with `save_`, covering comments, lists, plans and tasks. Three begin with `view_`, for lists, the plan and a single task, and `search_tasks` handles searching. There is no delete tool among the eight, and Taskaid states that no tool deletes anything, though a save can replace a note or a day's plan.